Each night a library's cataloguing script asks Claude to suggest subject headings for new books. The developer counts outgoing requests for one stubborn failure and finds three of them, although the code made one call. The Claude API SDKs explain the count: by default, a failed request is retried up to two times, which makes three attempts in all.

The number is a client setting. It is named `max_retries` in Python, `maxRetries` in TypeScript and PHP, `.maxRetries()` in Java, `MaxRetries` in C#, `option.WithMaxRetries()` in Go, and `.max_retries()` in Rust. A higher value allows more retries. If the script's job queue already reschedules failed books and the developer wants one attempt per call, a value of `0` turns the SDK's retries off.